**Q: We have both a Claude Console organization and a Claude Enterprise one. I've scoped two separate usage-reporting integrations, since surely their APIs differ. Right?**

You can cut that to one. The Usage and Cost Analytics API (beta) serves both organization types through identical endpoints, parameters, and response fields, so a single integration handles Claude Console and Claude Enterprise. The credential you send does depend on the organization type, so make that configurable.

On the Enterprise side there is an extra option for chargeback, meaning assigning costs to whoever incurred them: a Claude Enterprise organization can break cost and token usage down by claude.ai project and by project tag.